To support a ticket buyer comprehensively, StubHub's customer service AI draws on order context, customer details and real-time data from the company's knowledge base. The link to those internal systems is a Retrieval-Augmented Generation (RAG) pipeline, and the model on the other end is Claude. Anthropic describes this arrangement in its case study of StubHub, the marketplace for live event tickets.